**Resuming without passing the token yourself**

A paused Resumable Messages turn on the Claude API (beta) is continued with a resumption token, yet one path in the Claude SDK spares you from attaching it. Send a request with no messages on the thread, or start a new tool runner there, and the token goes along with the request. The component that does this is the SDK's thread helper.